Both Claude Sonnet 4.5 and Claude Sonnet 4 lead to the same main differences on Claude Sonnet 5.6. Thinking is always on, whether or not a Messages API request asks for it. Four things return errors: thinking budgets, sampling parameters, prefill (ending `messages` with a prefilled assistant turn), and forced tool use. The price per token is lower, though the same text yields about 30 percent more tokens. The steps written for Claude Sonnet 4 also serve older Sonnet models, Claude Sonnet 3.7 among them.